The `betaZodTool` helper is imported from `@anthropic-ai/sdk/helpers/beta/zod` and paired with `z` from `zod/v4`. It takes `name`, `description`, `inputSchema` and `run`, and produces a tool that the Claude Managed Agents session tool runner (`client.beta.sessions.events.toolRunner`, TypeScript SDK) can execute. The `name` has to match the name of the custom tool on the agent.

```typescript
import { betaZodTool } from "@anthropic-ai/sdk/helpers/beta/zod";
import { z } from "zod/v4";

const runTests = betaZodTool({
  name: "run_tests", // named as on the agent
  description: "Run the test suite",
  inputSchema: z.object({ test_path: z.string() }),
  run: async () => "All 42 tests passed.",
});
```